After a reorganization, a team lead works with new colleagues on new initiatives, while an older project has gone quiet. She wants Claude's record of her workplace to catch up.

Running `/productivity:update --comprehensive` in Anthropic's productivity plugin includes the step "Suggest New Memories". The `update` skill has Claude surface entities that are not yet in memory, listing new people and new projects or topics with how often they were mentioned and in what context, plus suggested cleanup. The skill's examples include:

```
| Maya Rodriguez | 12 mentions | design, UI reviews |
| Starlight | 15 mentions | planning docs, product |
- **Horizon project** — No mentions in 30 days. Mark completed?
```

Suggestions are presented grouped by confidence. Claude offers to add high-confidence items directly and asks her about the low-confidence ones.